The Zoom Plugin is a partner-built Claude plugin for planning, building and debugging Zoom integrations, kept in the anthropics/knowledge-work-plugins GitHub repository. Inside its Video SDK skill sits a React Native reference titled "High-Level Scenarios". That reference lists four kinds of app: a branded mobile collaboration app, a telehealth/support app, a creator/live event companion, and enterprise field collaboration. Each one comes with two short points about what such an app does or should do.